Skill scanning of GitHub repositories in Claude Managed Agents (beta) is a one-time step at session start that covers each mounted repository's root `.claude/skills` directory. Two later changes bring in no repository skills. Commits pushed to an already mounted repository mid-session are not picked up, and a repository added to the running session is not scanned. Start a new session to get updated skills. Repository skills are available in cloud sandboxes only.